Weather Forecast and Weather Summary are two widgets in the Tomorrow.io Weather MCP App, a plugin listed in the Claude marketplace. Weather Forecast displays current conditions plus a 6-day outlook for any location. Weather Summary is a quick snapshot that combines a 24-hour natural-language forecast with a today-vs-yesterday comparison. Both appear as interactive visualizations inside a Claude conversation.